A DevOps engineer named Hana copied a release pipeline into a colleague's repository and trimmed what looked like boilerplate. On the next tag push, the job that lists their server in the MCP Registry (currently in preview) stopped with "Authentication failed".

In the GitHub Actions publishing workflow, that message points to two things worth checking. If the workflow uses GitHub OIDC authentication, the recommended method that needs no dedicated secret, the job must have the `id-token: write` permission:

```yaml
jobs:
  publish:
    runs-on: ubuntu-latest
    permissions:
      id-token: write # Required for OIDC authentication
      contents: read
```

Otherwise, Hana should check the workflow's secrets. Authentication with a GitHub Personal Access Token reads a secret named `MCP_GITHUB_TOKEN`, while DNS authentication reads `MCP_PRIVATE_KEY`, which holds an Ed25519 private key. Hana's pipeline used OIDC, so she restored the permission line she had deleted.